To get a listing of an organization's API keys rather than the record of a single one, a client of the Claude API sends a GET request to `/v1/organizations/api_keys` with nothing appended. Adding a key's ID to the end of that path would instead reach the endpoint that retrieves one key. The ID-free GET request is the endpoint named List API Keys.